The privilege-log-review skill, found in the litigation-legal plugin of Anthropic's claude-for-legal GitHub repository, says that it does not produce or withhold documents. Producing means handing documents over in discovery, and withholding means keeping them back as privileged. The skill states the division of roles in one line: "It advises; attorney decides; attorney acts." Its own output is a reviewed privilege log with flags.